`contract_version` is a required integer on every quality register record in the claude-for-manufacturing plugin, and the contract is at version 1. When a row carries an older `contract_version`, the Quality Register page reads the fields it knows and treats the rest as absent. The contract attributes this handling to the contracts README, which holds the rules that govern every contract in the plugin.